**Briefing for Legal Teams: Docket Retrieval with Bloomberg Law and Claude**

**Audience.** Legal teams are the stated users of the Bloomberg Law plugin for Claude. Its marketplace listing says it is built for teams that need reliable docket research, case monitoring, and workflow integration powered by Bloomberg Law.

**Coverage.** Both federal and state court dockets are available through the plugin. A docket is the record that a court keeps of a case, made up of entries that note filings and other activity. "Market-leading" is the phrase the listing itself applies to the collection.

**Retrieval.** Users can retrieve docket details and filing information, according to the listing. Four tools carry names that point to this work:

- `BLAW__docket_get_metadata` is named for metadata.
- `BLAW__docket_get_entries` is named for docket entries.
- `BLAW__docket_get_filing` is named for a filing.
- `BLAW__docket_download_entry` is named for downloading an entry.

Two of these refer to entries and are easy to confuse. The `get` tool uses the plural, `entries`, and the `download` tool uses the singular, `entry`. `BLAW__docket_download_entry` is also the only one of the four whose verb is not `get`.

**Illustration.** A team reviewing a state court matter it has already identified would look to this group of four for the docket's details and for information on what has been filed. The same four names apply to a federal matter, since none of them is specific to a court level.